Claude Opus 5.5 and Claude Opus 5.6 can share one model group in an organization's rate limits. A workspace able to access only one of the two still counts as covered by that group. Provided the organization has a value for the group, it is listed for the workspace even with zero overrides stored. A model group whose models are all out of the workspace's reach doesn't apply. These rules govern `/v1/organizations/workspaces/{workspace_id}/rate_limits` in the Rate Limits API (Admin API) when `include_inherited=true` is passed.